Priya maintains a small local MCP server that indexes a project's design notes, and Claude Code launches it over stdio. To tell the server where the project lives, she has hard-coded an absolute path, which every colleague must edit after cloning the repository.

She can drop the fixed path. Starting with Claude Code 2.1.139, released May 11, 2026, MCP stdio servers received `CLAUDE_PROJECT_DIR` in their environment, matching what hooks already got. Her server can read that environment variable to find the project directory. If she ships the server inside a plugin, the same release let plugin configs reference the value in commands with this placeholder:

```
${CLAUDE_PROJECT_DIR}
```

The change applied to MCP servers that use stdio, so colleagues need 2.1.139 or later for her server to see the variable.